One prompt in, one printed answer out: this small Rust program does that against the Claude API with Anthropic's beta `anthropic` crate, inside an async `main` marked `#[tokio::main]`.

```rust
use anthropic::Client;
use anthropic::types::messages::{MessageCreateParams, MessageParam};

#[tokio::main]
async fn main() -> anthropic::Result<()> {
    let client = Client::from_env()?;
    let params = MessageCreateParams::new(
        "claude-opus-5-6",
        [MessageParam::user("Name three uses for a paperclip.")],
        16000,
    );
    let message = client.messages().create(&params).await?;
    println!("{}", message.text());
    Ok(())
}
```

The values are positional. `"claude-opus-5-6"` is the model, the array holds the messages, and `16000` is `max_tokens`, which is the order that `MessageCreateParams::new` expects.